Running an intended `rm -rf` in Claude Code's auto mode can take two approvals in the main conversation of an interactive session. The classifier model may block the recursive delete first, ahead of any prompt from your own rules. You allow it at the prompt reporting the auto mode block, Claude tries again, and you then confirm at a second prompt. That second prompt comes from an ask rule that matches on the command's content. Rules of this kind, `Bash(git push *)` for example, produce a permission prompt in auto mode.